**I've used Claude on Amazon Bedrock for a while and my code expects plain text back. If I enable citations on a PDF, I still just get text, right?**

Not quite. Once you add `"citations": {"enabled": True}` to the document dictionary, the structure of Claude's response changes significantly. Instead of returning only text, Claude returns multiple parts of two kinds:

- **Text parts** hold the regular response content that you already know.
- **Citations content parts** hold structured data that maps statements back to their locations in the source document.

Code written for a text-only response therefore needs to account for the citations content parts as well, since they carry the information about where Claude found supporting evidence for each statement.